Kenji is writing a support dashboard that shows Zoom settings both for individual employees and for the company account as a whole. The per-person lookups match the permission he picked, but one account-level call is missing from its list.

He is working with Zoom's TSP category of classic OAuth scopes, the named permissions an app is granted. According to `classic-scopes.md` in the Zoom plugin of Anthropic's knowledge-work-plugins repository, the two TSP read scopes differ by one API. `tsp:read` ("View your TSP account info") covers "List user's TSP accounts" and "Get a user's TSP account". `tsp:read:admin` ("View TSP info") covers those two and adds "Get account's TSP information". Since the dashboard needs that third call, `tsp:read:admin` is the read scope that matches it.